A radio station tags its archive of show notes with Claude in large overnight jobs. The developer is building a control panel where a producer can see the jobs, collect output, halt a mistaken run and clear old ones. On Claude Platform on AWS, four IAM actions manage existing message batches:

```text
ListBatchInferences    GET    /v1/messages/batches
GetBatchInference      GET    /v1/messages/batches/{id}
                       GET    /v1/messages/batches/{id}/results
CancelBatchInference   POST   /v1/messages/batches/{id}/cancel
DeleteBatchInference   DELETE /v1/messages/batches/{id}
```

The list action is plural, `ListBatchInferences`, while the other three end in the singular. `GetBatchInference` covers both a batch's metadata and its results, so anyone permitted to inspect a batch can also download what it produced. Submitting a new batch is a separate action, `CreateBatchInference`.